`subject_prefix` and `audience`, two matchers in a federation rule's `match` block, are strict: the first is case-sensitive and the second needs an exact element match in the JWT's `aud` claim. When a JWT verifies but its claims do not satisfy the block, the Workload Identity Federation exchange on Claude Platform returns `401 authentication_error`. Decode the token and compare every claim with the rule:

```bash
jq -rR 'split(".")[1] | gsub("-";"+") | gsub("_";"/") | @base64d | fromjson' <<< "$JWT"
```